Two people at the same university have sizing questions. One manages a soil science lab of twelve and would rather pay once a year. The other directs a research center of forty and wants everyone covered.

Anthropic's Claude Team plan for scientists allows 1–25 seats per group. The lab of twelve fits within that range. The center of forty exceeds it, and larger groups are asked to contact Anthropic.

Annual billing is available as well, at $0 per Standard seat or $180 per Premium seat, the seat type with more usage. Twelve Premium seats billed annually would come to $2,160 before applicable tax. These are promotional prices for verified research groups. They apply for 12 months from sign-up and are not guaranteed, with final pricing confirmed after verification.